Between phone calls, a solo advisor has seconds to read a message. If software wants to put something permanent in his library, he needs to see exactly what he's agreeing to and answer with a word.

The `/pre-meeting` skill of Anthropic's Claude for Financial Advisors plugin gives Claude a short request for saving holdings to the portfolio analytics platform, with the brackets filled in:

*"Nothing is saved for [household] in your [platform] library, so to run its risk and stress-test analytics I need to save these holdings there as "[name]", and I can't delete it afterwards — OK to save it, or should I leave the analytics out?"*

It states what would be saved, where, under what name, why, that it stays, and both answers, the no included. The skill adds that announcing an upcoming save is not asking.